**Am I right that the neighborhood statistics in Maryland Community Compass are only at the county level?**

No, they are finer-grained than that. The Neighborhood Insights feature of Maryland Community Compass provides dozens of metrics at the level of the census tract. Examples include poverty, tenure, cost burden, rental vacancy, and permits. County figures do appear, but as a benchmark: the tract metrics come with state and county medians for comparison. That lets you see, for example, how a tract's rental vacancy stands against the median for its county and the median for Maryland as a whole.